**Decision guide: does the Shopify peak webinar match your question?**

Farhan Thawar, Shopify's VP and Head of Engineering, is the featured speaker of "Engineers, agents, and Black Friday: what Shopify learned at peak," a webinar that claude.com lists for December 3, 2026, from 11:20 to 11:50 AM PT. His subject is what the Black Friday weekend revealed about Shopify's systems, people and agents. The four announced topics each answer a different question.

**If you want to find failures before customers do.** The session lists how to break your systems on purpose, months before your customers can.

**If your team holds back releases ahead of its busiest period.** That practice is a deploy freeze, and one topic is how to keep both engineers and agents merging through it without putting the peak at risk.

**If you are deciding whether to rely on an AI tool.** Another topic is how to test the tool against your team's past decisions before you trust it with new ones.

**If you are dividing work between agents and people.** The webinar lists where agents earned their place in peak preparation, and where a person still has to make the call.

**If you want Anthropic's own position.** This talk does not supply it. The webinar belongs to the Guest Lecture Series on Engineering Leadership, and its listing states that the speaker's views are their own and don't represent Anthropic.